**Trusted access programs in my Bedrock console shows no Zero Data Retention for Platforms card. I guess AWS excluded our account?**

That conclusion is premature. When the console page lacks the program, the **Request access** button or the **Opt in** button, the remedy is to switch to the AWS CLI. For the access request, run:

```bash
aws bedrock start-trusted-access-program-account-application \
  --program-identifier anthropic-zdr-platform \
  --region us-east-1
```

The response settles the question. An `applicationToken` means you can continue with the zero data retention (ZDR) setup on Amazon Bedrock. A `ResourceNotFoundException` means that AWS doesn't offer the program to this account, and your next move is to send the AWS account ID to your Anthropic account team.